"I'm new to grant writing. What are best practices?" calls for expert guidance rather than a list of organizations, and so does a question about recent trends in climate philanthropy. Claude can answer both by drawing on Candid's research reports, training materials, blog posts, and curated daily news. Access to those resources comes from knowledge search, a capability of the Candid connector, which paid Claude plan users can enable while it is in beta.